**Questions and answers: what to send back when a file operation fails**

These questions concern Claude's text editor tool on the Claude API. The tool is named `str_replace_based_edit_tool`, and its type is `text_editor_20250728` for Claude 4 and later models. It is a client-side tool: Claude requests a command in a `tool_use` block, and your application runs it in your environment.

*Where does an error go?* It goes in the next `user` message, inside a `tool_result` block. That block repeats the ID of the failed call in `tool_use_id`, carries readable error text in `content`, and sets `"is_error": true`.

*What if Claude asks for a file that isn't there?* Whether Claude tried to view the file or to modify it, answer with a missing-file error:

```json
{
  "role": "user",
  "content": [
    {
      "type": "tool_result",
      "tool_use_id": "toolu_01A09q90qw90lq917835lq9",
      "content": "Error: File not found",
      "is_error": true
    }
  ]
}
```

*What if the file exists but the text to replace does not?* The `str_replace` command swaps one string for another. When its search text matches nothing in the file, keep the same block shape and use a message such as "Error: No match found for replacement. Please check your text and try again."

*What if access is refused?* Permission problems can arise while creating, reading or modifying a file. Each is reported as an error result, with text such as "Error: Permission denied. Cannot write to file."

*Does the flag change from case to case?* No. A missing file, an unmatched replacement and a permission problem all carry `"is_error": true`. The message in `content` is what tells the three apart.